**Q: Can an adviser call the firm "leading" or play up its SEC status, according to the Claude for Financial Advisors checklist?**

A: Both can draw a flag. The SEC compliance checklist in Anthropic's Claude for Financial Advisors plugin, dated July 2026, marks "best," "top," "#1" and "leading" for rework when they appear without substantiation and a source. Superlatives about past picks are flagged when they lack fair-and-balanced context. On SEC status, the checklist flags "approved/vetted by the SEC," and it flags the use of "RIA" (registered investment adviser) as a credential that implies endorsement. These red flags apply to any audience and any channel.